An admin script for Claude Managed Agents (beta) might need to see all sessions, inspect one, interrupt it and delete it. With cURL, each need maps to one request. Seeing sessions is a `GET` on `https://api.anthropic.com/v1/sessions`. Inspecting one appends its ID, giving `GET /v1/sessions/$SESSION_ID`. Interrupting it means a `POST` of `{"events": [{"type": "user.interrupt"}]}` to `/v1/sessions/$SESSION_ID/events`. Deleting it is `DELETE /v1/sessions/$SESSION_ID`. One header set serves all four:

```bash
HEADERS=(
  -H "Content-Type: application/json"
  -H "x-api-key: $ANTHROPIC_API_KEY"
  -H "anthropic-version: 2026-10-21"
  -H "anthropic-beta: managed-agents-2026-04-01"
)
```